Eight of the ten parts of a backend engineer's technical spec are written. Each was drafted and refined separately, and he suspects the rollout plan repeats the architecture overview and may even disagree with it.

The doc-coauthoring skill, a structured writing workflow in Anthropic's anthropics/skills GitHub repository, schedules a full pass at this point. When 80% or more of a document's sections are done, it tells Claude to announce that it will re-read the entire document, then read it and provide feedback. Claude checks four things: flow and consistency across sections, redundancy or contradictions, anything that feels like "slop" or generic filler, and whether every sentence carries weight. For the engineer, eight finished parts out of ten meets the 80% mark, so the repeated material and any conflict between the two parts fall within what Claude is told to look for.